**Q: `cwd` vs `workspace.current_dir` vs `workspace.project_dir` in the Claude Code status line input. What's the difference?**

Two of the three are identical. In the JSON that Claude Code pipes to a status line script, `cwd` and `workspace.current_dir` both contain the current working directory. Prefer `workspace.current_dir`, because it is consistent with its sibling field `workspace.project_dir`.

`workspace.project_dir` means something else: it is the directory where Claude Code was launched. If the working directory changes during a session, `cwd` follows the change and the two values can differ:

```json
{
  "cwd": "/current/working/directory",
  "workspace": {
    "current_dir": "/current/working/directory",
    "project_dir": "/original/project/directory"
  }
}
```

Read `workspace.current_dir` to show where the session is now, and `workspace.project_dir` to show where it started.